An agent's conversation history stays stored after the work ends, and it remains there until the developer deletes it. That is how sessions behave in Claude Managed Agents (beta), where they are stateful resources. The product's data-handling status matches this behavior: it is not eligible for zero data retention, abbreviated ZDR. Self-hosted Managed Agents under Legacy ZDR is the sole exception to that rule.